The owner of a job shop has just won her first automotive work. After an early reject, she wonders whether she can answer the customer with a free-form letter, and whether Claude can help if a stricter format is expected.

According to the reference for the root-cause-capa skill in Anthropic's Claude for Manufacturing plugin, many customers, especially in automotive and aerospace, contractually require the 8D format. An 8D is a problem report in eight disciplines, running from D1 (Team) to D8 (Close and recognize). If her customer is among them, a letter won't meet the requirement. The reference says the format's rigidity is precisely why the 8D is a good drafting target: "it is a fixed shape." Each discipline has a defined place, and the skill specifies what Claude drafts each from and which ones it leaves as placeholders.